**One of our customers gave us their KMS key to register as a Claude API external key. How do I tie it to that customer, and can I reassign it if I get it wrong?**

Pass `user_profile_id` when you call the beta Create External Key endpoint (`POST /v1/organizations/external_keys`). A user profile represents one of your customers, so a customer's key should be bound to that customer's own profile:

```json
"user_profile_id": "uprof_01SDCCSbTxrXDpWc1phhtcfK"
```

Reassigning isn't possible, because the binding cannot be changed later. Check the ID before sending the request. The binding also limits where the key can go: a key bound to a user profile can only be attached to a Workspace that has the same user profile.